**Q: My original session had checkpointing on, so the resumed session should inherit it. Why does my Python rewind fail with "File rewinding is not enabled"?**

Enabling it on the original session alone isn't sufficient. In the Claude Agent SDK, the session that performs the rewind must have file checkpointing enabled in its own options, and a resumed session is no exception. Options that pass only `resume` will produce this error. Include both settings, with `session_id` holding the ID of the original session:

```python
options = ClaudeAgentOptions(
    enable_file_checkpointing=True,
    resume=session_id,
)
```

TypeScript follows the same rule: the resumed query's options need `enableFileCheckpointing: true` along with `resume` before you call `rewindFiles()`.